**Q: I thought prompt hooks in Claude Code plugins were only used for PreToolUse checks. True?**

No. The plugin-dev toolkit's hook migration guide, in its hook-development skill, shows a prompt hook on the `Stop` event too. A prompt hook is one where an LLM evaluates natural language instructions in place of a script. The guide's example migrated `hooks.json` contains, alongside its `PreToolUse` entries, a `Stop` entry with the matcher `*` and `"type": "prompt"`, and its prompt asks for verification that tests were run if code was modified:

```json
"Stop": [
  {
    "matcher": "*",
    "hooks": [
      {
        "type": "prompt",
        "prompt": "Verify tests were run if code was modified"
      }
    ]
  }
]
```